The Admin roles page at admin.claude.com lists the people who administer a parent organization in Claude centralized management, in beta on Enterprise plans. Selecting "Add admin" gives someone a parent role. The two parent roles are owner and admin, and only owners choose who holds them. A parent role doesn't add the person to a child organization or let them sign in to one.